**Decision guide: migrate or start fresh when your employer claims its domain in Claude Enterprise**

If you created a personal Claude account with your work email and your company then claims that domain for its Claude Enterprise organization, you have 30 days from the start of the claim to pick one of two paths.

**Bring your history** if your existing conversations and projects are still useful to you. They move into a new account inside the company's organization.

**Start fresh** if you don't need that history. You receive a new organization account without it. This is also the outcome if you let the window close without deciding, so anyone who wants their conversations and projects has to choose migration actively.

Some consequences are identical on both paths, so they should shape your preparation more than your choice:

- Your personal account is deactivated. Migrating, starting fresh and doing nothing all end that way, and no option keeps the old account alive.
- Custom skills stay behind. A personal-account migration does not transfer them, so export every skill you want to keep before you migrate.
- Authorizations for connected apps are revoked. You reconnect each app from the new organization account, and you add any custom connectors again there. Both steps are subject to your organization's policy.

A sensible order is to export skills, note the apps and custom connectors you use, make your choice, and then reconnect apps from the new account.